Noticing that you are typing a multi-step prompt into Claude Code for the second time is the signal to save it for reuse. Claude can do the work itself. Ask it to "make me a /standup skill that summarizes what I worked on today from git log", and the next morning you only have to type `/standup`. What Claude creates is a skill, a reusable prompt run as a slash command.